Tom is a journalist beginning a story on housing in Spanish cities. His editor added a Spanish property data plugin to Claude, but Tom has never used it and isn't sure how to phrase a request. He needs market figures, some properties on offer, and facts about who lives in each area.

The plugin is Fragua Data Spain, which provides Spanish real estate insights from Fragua by Atlas Real Estate Analytics. Among its included skills is one called `get-started`. Its purpose is to explain how to ask Fragua Data Spain for three kinds of information: Spanish real estate market data, listings and demographics.

Those three kinds line up with what Tom needs, so `get-started` is the part of the plugin that addresses his question. The plugin's other skill, `fragua-data-spain-governance`, has a different job, which is guiding real-estate analyses such as valuations and comparables.